Viewing, listing and searching GitHub issues each have a sample call in the duplicate-finding workflow of the anthropics/claude-code repository. To view an issue, Claude can run `./scripts/gh.sh issue view 123`, and adding `--comments`, as in `./scripts/gh.sh issue view 123 --comments`, shows it with comments. Listing issues is shown as `./scripts/gh.sh issue list --state open --limit 20`. Searching is shown as `./scripts/gh.sh search issues "query" --limit 10`. All four examples use the `./scripts/gh.sh` script and appear in the dedupe command, `.claude/commands/dedupe.md`.